Two short lists of needs help decide how to access Claude. The first list is a brand-new integration, access to the full feature set, or a wish to deal with Anthropic directly; any of these points to the first-party Claude API. The second list is a commitment already made to a cloud provider, specific compliance requirements, or a preference for consolidated cloud billing. A team whose needs are on that list is best served by a cloud platform API on AWS, Google Cloud, or Microsoft Azure.